A freelancer is reviewing a client's podcast show-notes generator, which runs on the Claude API. The client has mentioned what the monthly bill comes to and pasted a day of the app's own `usage` logs, but there are no usage and cost reports to work from. The freelancer is tempted to promise specific dollar savings.

With app-side `usage` logs, or with only a user-reported bill total, each cost lever's savings ceiling (the most a change such as prompt caching could save) is stated as a percentage of the current bill. Dollars appear only as a parenthetical, in the form "(~ $Y at your reported $X/mo)".

The percentage is the claim, and the dollar figure is the client's own arithmetic applied to a number they supplied. Dollar ranges labeled `measured` belong to reviews backed by usage and cost reports, which keeps estimates visibly apart from measurements.